Claude Managed Agents, in beta, and the Messages API differ in who runs the agent. Managed Agents is hosted by Anthropic: agents are stateful and server-managed, Anthropic hosts tool execution, agent configs persist, and each session gets its own sandbox. The Messages API is where a developer builds a custom agent loop. Platform support for Managed Agents varies, and on a platform that lacks it the alternative is the Messages API with tool use.